At a freight company, a Java service uses the Claude API to summarize shipment notes. The developer wants separate handling for a rejected key and a network drop, and guesses at class names from a colleague's Python code. The guesses don't match.

The Claude API Java SDK has its own names, all in `com.anthropic.errors.*`:

| Failure | Class |
|---|---|
| 400 | `BadRequestException` |
| 401 | `UnauthorizedException` |
| 403 | `PermissionDeniedException` |
| 404 | `NotFoundException` |
| 422 | `UnprocessableEntityException` |
| 429 | `RateLimitException` |
| >=500 | `InternalServerException` |
| network | `AnthropicIoException` |

The base class is `AnthropicServiceException`. The two names this developer needs differ most from Python's: a 401 is `UnauthorizedException` where Python has `AuthenticationError`, and a network failure is `AnthropicIoException`, spelled with a lowercase "o", where Python has `APIConnectionError`.